# Worked Example: Finding Engineering Salaries with Claude and SQLite

This example traces one question through the Python program in the Claude Cookbook notebook "How to make SQL queries with Claude".

**The data.** `conn = sqlite3.connect("test_db.db")` opens or creates the database file, and `cursor = conn.cursor()` supplies a cursor. `CREATE TABLE IF NOT EXISTS employees` sets up id, name, department and salary. Five tuples stored in `sample_data` go in through `cursor.executemany("INSERT INTO employees VALUES (?, ?, ?, ?)", sample_data)`, and `conn.commit()` follows.

**The schema text.** The program reads `cursor.execute("PRAGMA table_info(employees)").fetchall()` and, for every column `col`, writes the name `col[1]` and the type `col[2]` on one line. The result is `schema_str`:

```text
CREATE TABLE EMPLOYEES (
id INTEGER
name TEXT
department TEXT
salary INTEGER
)
```

**The request.** The helper `ask_claude(query, schema)` merges its two arguments into a string called `prompt`, submits it as the only user message, and returns the SQL as a string. With `client = Anthropic()` and `MODEL_NAME = "claude-opus-5-5"`, its API call is:

```python
response = client.messages.create(
    model=MODEL_NAME, max_tokens=2048, messages=[{"role": "user", "content": prompt}]
)
```

**The question and answer.**

```python
question = "What are the names and salaries of employees in the Engineering department?"
sql_query = ask_claude(question, schema_str)
```

In the notebook, `claude-opus-5-5` returned `SELECT name, salary FROM EMPLOYEES WHERE department = 'Engineering';`.

**The execution.** Claude has only authored the statement at this point. The program runs it with `results = cursor.execute(sql_query).fetchall()` and prints each row:

```text
('Jane Smith', 75000)
('Emily Brown', 80000)
```

Once the work is finished, `conn.close()` shuts the database connection.